**Letting the agent reach a second folder**

*My Python Agent SDK agent runs in one repo but needs a shared library in a sibling directory. How do I grant access, and does anything else come along with it?*

List the folder in the `add_dirs` field of `ClaudeAgentOptions` (`list[str | Path]`, default `[]`), which holds additional directories Claude can access. The SDK passes each entry to Claude Code as `--add-dir`.

More can come along. With the `project` setting source, chosen through the `setting_sources` option, Claude Code also loads each added directory's skills, commands, and subagents.

```python
from claude_agent_sdk import ClaudeAgentOptions

options = ClaudeAgentOptions(
    cwd="/work/app",
    add_dirs=["/work/shared-lib"],
)
```